Request headers that carry a credential, select an org or tenant, override routing or the host, or change API behavior need user approval when a Claude for Teams or Claude for Enterprise organization sends them to Claude Code in a server-managed `env` block. `X-Api-Key`, `Authorization`, `Host`, `anthropic-beta` and the `X-Amzn-Bedrock-*` family belong to that group. A header such as `Accept-Language`, which just tags the request, goes through without the dialog. The variable holding these header lines is `ANTHROPIC_CUSTOM_HEADERS`, and the check arrived in v2.1.251; older versions applied any value unprompted.